**Q: MCP sampling tool loop: what shape do I send tool results back in?**

Use a `ToolResultContent` block inside a user message. SEP-1577 (Sampling With Tools, created 2025-09-30) defined it for the Model Context Protocol method `sampling/createMessage` like this:

```typescript
interface ToolResultContent {
  _meta?: { [key: string]: unknown };
  type: "tool_result";
  toolUseId: string;
  content: ContentBlock[];
  structuredContent: object;
  isError?: boolean;
}
```

Only `_meta` and `isError` are optional in that definition, and `content` is always an array of `ContentBlock`. The proposal also says a sampling message with tool result blocks MUST NOT contain other content types. Because the SEP is Final and doesn't reflect changes made after finalization, check the current MCP specification before relying on these exact fields.